A beekeeping supply shop's developer pasted a GitHub token straight into the Python script that launches a coding agent. The repository's default branch is also an experimental one, while fixes belong on `main`.

One `github_repository` resource in Claude Managed Agents settles both points. It goes in the `resources` list of `client.beta.sessions.create`:

```python
import os

repo = {
    "type": "github_repository",
    "url": "https://github.com/owner/repo",
    "authorization_token": os.environ["GITHUB_TOKEN"],
    "checkout": {"type": "branch", "name": "main"},
}
```

`os.environ["GITHUB_TOKEN"]` pulls the GitHub Personal Access Token from an environment variable, so the script no longer contains it. `checkout` selects `main`; leaving it out gives the repository's default branch. The `type`, `url` and `authorization_token` fields are required. The repository is cloned before the agent starts working, and with no `mount_path` given it lands in `/workspace/<repo-name>`.